# Code Review: A Trivia Bot That Forgets Its Own Question

The bot below uses the Anthropic Go SDK to run a quiz on the Claude API. It asks a question and then grades the player's answer, but each call starts from nothing.

```go
client := anthropic.NewClient(option.WithAPIKey("my-anthropic-api-key"))

func ask(text string) {
	message, _ := client.Messages.New(context.TODO(), anthropic.MessageNewParams{
		MaxTokens: 1024,
		Model:     anthropic.ModelClaudeOpus5_6,
		Messages: []anthropic.MessageParam{
			anthropic.NewUserMessage(anthropic.NewTextBlock("You host a quiz. " + text)),
		},
	})
	fmt.Printf("%+v\n", message.Content)
}
```

**Request shape.** `MaxTokens`, `Model` and `Messages` are all set, and the user turn is built properly from `NewUserMessage` and `NewTextBlock`. The discarded error is the flaw: check `err` before touching `message`.

**History.** Only the newest text is sent. A multi-turn exchange keeps one slice, adds Claude's reply with `message.ToParam()`, adds the player's next message, and sends everything again.

**Role instruction.** "You host a quiz" belongs in `System`, which holds a `[]anthropic.TextBlockParam`.

**Key.** The literal can go. `anthropic.NewClient()` with no arguments reads `ANTHROPIC_API_KEY` from the environment.

Suggested revision, with `client` and `messages` kept between calls:

```go
client := anthropic.NewClient()
messages := []anthropic.MessageParam{}

ask := func(text string) {
	messages = append(messages, anthropic.NewUserMessage(anthropic.NewTextBlock(text)))
	message, err := client.Messages.New(context.TODO(), anthropic.MessageNewParams{
		MaxTokens: 1024,
		Model:     anthropic.ModelClaudeOpus5_6,
		System: []anthropic.TextBlockParam{
			{Text: "You host a quiz."},
		},
		Messages: messages,
	})
	if err != nil {
		panic(err)
	}
	messages = append(messages, message.ToParam())
	fmt.Printf("%+v\n", message.Content)
}
```